**I suspect my tab-tracking block is what's failing validation. Is there a checklist?**

The `browser_state` block reports tabs and state changes for the browser use tool (`browser_toolset_20260801`). The Claude API returns `invalid_request_error` in cases that include these:

- The block is on an `is_error: true` result.
- The result doesn't answer a browser member call (a call to one of the toolset's tools).
- One result holds more than one such block.
- `tabs` is non-empty but lacks exactly one `active: true` entry.
- A `tab_id` is repeated.
- A `tab_opened` entry names a `tab_id` missing from `tabs`.
- Two state changes share one `download_id`.
- A state change has a field that its `type` doesn't declare.
- A field exceeds its limits.

A valid block:

```json
{
  "type": "browser_state",
  "tabs": [
    { "tab_id": "tab-1", "title": "Documentation", "url": "https://example.com/docs", "active": true },
    { "tab_id": "tab-2", "title": "Pricing", "url": "https://example.com/pricing" }
  ],
  "state_changes": [{ "type": "tab_opened", "tab_id": "tab-2" }]
}
```